# Code review: usage tracking in a Python Agent SDK service

A pull request for a service built on the Claude Agent SDK for Python adds these handlers. `invoice_customer` is the service's own function.

```python
steps = []

def on_assistant(message):
    steps.append(message.message.usage)

def on_result(result, customer):
    invoice_customer(customer, result.total_cost_usd)
```

**Comment 1: wrong path for Python.** `message.message.usage` is the TypeScript shape. Python's `AssistantMessage` dataclass has no such inner layer. Token counts are at `message.usage`, and the ID is at `message.message_id`.

**Comment 2: duplicates.** The list gains an entry for every assistant message. When Claude calls more than one tool in a turn, all messages from that turn repeat the same ID and the same usage, so any sum over `steps` double-counts. Key the data by ID.

**Comment 3: blocking.** `total_cost_usd` is computed by the client as an estimate. It is not authoritative billing data, and it must not be used to bill end users or to drive a financial decision. The same applies to `costUSD`. Logging the number for development insight or approximate budgeting is fine.

**Comment 4: suggestion.** The team wants to see which model accounts for the spend. The result message already breaks cost down by model in `model_usage`. The TypeScript SDK names the same field `modelUsage`.

Revised version:

```python
usage_by_id = {}

def on_assistant(message):
    usage_by_id.setdefault(message.message_id, message.usage)

def on_result(result):
    print("estimated total:", result.total_cost_usd)
    print("by model:", result.model_usage)
```

The invoicing call is gone, and each message ID now contributes its usage exactly once.